Parking-fine appeals at a city office are sorted by a Java service. Its developer has exported the Google project and workspace settings in the container and is about to write code that reads each one by hand.

The Java SDK for Claude Models on Google Cloud (Anthropic managed) has a call for this: `GoogleCloudBackend.fromEnv()`. It reads Application Default Credentials, which supply the Google access token, along with these environment variables:

| Setting | Variable |
| --- | --- |
| Project ID | `ANTHROPIC_GOOGLE_CLOUD_PROJECT`, then `GOOGLE_CLOUD_PROJECT` |
| Workspace ID | `ANTHROPIC_GOOGLE_CLOUD_WORKSPACE_ID` |
| Location | `ANTHROPIC_GOOGLE_CLOUD_LOCATION` |
| Base URL | `ANTHROPIC_GOOGLE_CLOUD_BASE_URL` |

Java differs from the other SDKs in using this call. The location defaults to `global` and should be left there, and an unset base URL is derived from the project, location and workspace ID.